**Q: Can a hook stop my agent's session from changing to a particular model? And can I find out when the model changes by automatic fallback?**

The TypeScript Claude Agent SDK has a hook event for each need. Neither is available in the Python SDK.

`PreModelSwitch` fires on a requested model switch, before the switch happens, and your callback can block it. Blocking a switch to a specific model is a typical use.

`PostModelSwitch` fires when the session's model changes, and that includes an automatic fallback. One use is giving Claude model-specific guidance for the new model.

The triggers differ: `PreModelSwitch` is tied to requested switches, while `PostModelSwitch` is the event that covers automatic fallback, so listen there to learn about fallbacks.